Publishing a page or editing a content fragment can be done by describing the task in words, without working through the AEM user interface. That is the claim made in the Claude marketplace listing for the Adobe Experience Manager (AEM) plugin. The same listing says that creating and searching pages and content fragments work this way too, so the user states the need and the plugin acts in AEM.